**Q: I made a bundle in Claude Tag. How do I give it to one whole Slack workspace and not everything?**

There are two routes in the Claude Tag admin settings at `claude.ai/admin-settings/claude-tag`. On the bundle's page, look under **Where it applies**: while the bundle is switched off for **Slack** (the scope that covers every connected workspace), each paired workspace is listed there. Turn on the switch for the one you want and select **Save changes**. Alternatively, go to the **Channels** tab, open the workspace's page, and choose **Add > Bundle** under **Claude's access**.

If the workspace you want is missing, it has to be paired first. An Owner or a Claude Tag admin can make this change, and it takes full effect in new threads.